The only staff lawyer at a mid-sized manufacturer has a stack of supplier agreements to read, mark up and send back, plus a research question from the sales team. She wants a tool made for lawyers who work inside a company. GC AI is a legal platform built on Claude and tailored for in-house legal teams. In its Powered by Claude directory listing, GC AI says it uses Claude to power contract analysis, redlining (marking proposed edits on a contract) and legal research workflows, which match her three tasks. The company names three things that it adds to Claude: domain-specific prompting, system-level context and enterprise-grade guardrails. GC AI claims this approach delivers faster and more accurate legal outcomes. The directory tags it Business intelligence.